**Will my output change after I delete the sampling fields?**

That depends on which Claude model the request targets. If the model allowed non-default values and the request lowered the temperature for steadier results, as is possible with Claude Sonnet 4.6, the steadying effect disappears. If the model only ever took the defaults, which is the case for Claude 4.7 and later, sampling continues exactly as before. The deletion itself is mandatory on Claude API version `2026-10-21`, which returns a 400 error for any request carrying `temperature`, `top_p` or `top_k`.